Marisol runs the help desk at a logistics firm whose staff use Claude Desktop through the company's LLM gateway. Her tickets look unrelated: a pop-up, blocked steps, replies that error out. They can share one cause. In Auto mode, a safety check reviews Claude's actions, and by default the model provider behind the gateway does the review and returns a verdict for each action. When a session asks for that review and the gateway or provider doesn't meet the requirements, users see one of four outcomes:

* A card or notice about Claude Code's built-in safety check
* No message, while work continues
* Actions shown as `Blocked`
* Failed turns in Auto mode

The built-in check ends for all organizations on February 16, 2027. After that, it reviews actions in none of these cases, and an action that needs a review but gets no verdict waits for a user's approval or doesn't run.